**Sending a user request together with a single tool in Python**

Suppose an app wants Claude to handle a scheduling request with one calendar tool available. Anthropic's example passes five arguments: the model (`claude-opus-5-6`), a `max_tokens` of 1024, the tool list, a `tool_choice` of type `auto` with parallel tool use disabled, and the user message. In the Anthropic Python SDK they all go into `client.messages.create`, where `tools` is the list holding that single definition:

```python
import anthropic

client = anthropic.Anthropic()
response = client.messages.create(
    model="claude-opus-5-6",
    max_tokens=1024,
    tools=tools,
    tool_choice={"type": "auto", "disable_parallel_tool_use": True},
    messages=[{"role": "user", "content": "Schedule a sync with bob@example.com on March 30, 2026 at 10am."}],
)
```